**Does the game master remember its reasoning?**

An indie studio runs a text adventure in which Claude acts as game master across long sessions. Players can pick between two Claude models. The developer's session code assumes that all reasoning from earlier turns stays in front of Claude, whichever model the player picked.

On Claude Platform, a response can carry thinking in thinking blocks, and which earlier thinking blocks are kept in context depends on the Claude model in use. No single retention rule can be assumed for every model.

The studio should look up the retention behavior separately for each of the two models it offers. If the plot logic relies on earlier thinking staying in context, that reliance has to be confirmed per model. The same check applies whenever the studio adds another Claude model to the menu.